# Practice set: one-liners for the `ant` CLI, with answers

These exercises use the Anthropic CLI (`ant`) and the Managed Agents `beta:agents` commands. The `beta:` prefix sets the matching `anthropic-beta` header automatically.

**1. Print the ID of every agent in a form another command can consume.**

```sh
ant beta:agents list --transform id -r
```

On a list endpoint this produces bare IDs, one on each line, ready for `xargs`.

**2. Store only the first agent's ID in a variable, without `head`.**

```sh
FIRST=$(ant beta:agents list --transform id -r --max-items 1)
```

`--max-items N` bounds the whole result set. `--limit` would be the wrong choice, because it only sets the server page size and list endpoints auto-paginate.

**3. Show when each version of that agent was created, omitting other fields.**

```sh
ant beta:agents:versions list --agent-id "$FIRST" --transform '{version,created_at}' --format jsonl
```

Every output line is a JSON object holding just `version` and `created_at`.

**4. Repeat exercise 3 for up to five agents.**

```sh
ant beta:agents list --transform id -r --max-items 5 \
  | xargs -I{} ant beta:agents:versions list --agent-id {} --transform '{version,created_at}' --format jsonl
```

The line-per-ID output lets `xargs` run the versions command once per agent.

**5. A PowerShell user types `ant @completion pwsh` and gets no completion output. Why?**

Unquoted, `@completion` is taken by PowerShell as a variable and removed before `ant` receives it. The correct form is `ant '@completion' pwsh`. The other accepted shells are `zsh`, `bash` and `fish`, and the quotes should be kept for the command in general.